`service` is the field on a `system_actor` that names which automated Anthropic process acted. In the Claude Connectors API (beta, Claude Enterprise organizations only), it is always set when a connector's `created_by` is a `system_actor`. `default-connectors` is the process that adds an organization's default connectors. `connector-migration` is the process that turned the organization's earlier Google integrations (Gmail, Google Calendar, Google Drive) into connectors.

```json
"created_by": {
  "type": "system_actor",
  "service": "connector-migration"
}
```